**Rollout checklist: cache diagnostics on the Claude API or Google Cloud**

Cache diagnostics compares consecutive Claude Messages API requests and reports where the prompt prefix diverged, which explains unexpected prompt cache misses. Work through these items before enabling it in a service.

1. **Confirm the API surface.** The feature is available through the Messages API on two platforms: the Claude API and Claude Models on Google Cloud (Anthropic managed). Model choice is not a constraint, because every model supports it. Anything built on Managed Agents is out of scope, since the feature is not available there.

2. **Keep each conversation in one workspace.** The request named in `diagnostics.previous_message_id` has to have run in the same organization and workspace as the new one. If it did not, the response reports `previous_message_not_found`.

3. **Record the value that proves a shared workspace.** The check differs by platform:

   | Platform | What to compare |
   | --- | --- |
   | Claude API | The `anthropic-workspace-id` response header on both responses |
   | Claude Models on Google Cloud (Anthropic managed) | The workspace ID in both request URLs |

4. **Note the data handling status.** Calls to `/v1/messages` with `diagnostics` are eligible for zero data retention (ZDR) with a qualification, and restrictions apply to Covered Models. They are not HIPAA eligible. For this feature Anthropic stores neither the raw prompt text nor Claude's outputs; a fingerprint of hashes and token-count estimates is kept briefly so that the following request can be compared with it.

5. **Send the object on every turn.** Pass `"previous_message_id": null` first, then the latest response `id` on each later turn.